# How enterprises grade the risk of an Agent Skill

An Agent Skill is a directory containing a `SKILL.md` file, any markdown files it references, and optional scripts or resources that give Claude instructions. Administrators who govern Skills across an organization face two separate security questions. One asks whether Skills are safe in general, and the platform-level security considerations for Agent Skills answer it. The other asks how to vet one particular Skill. For that, the tools are a risk tier assessment and a review checklist, both applied before deployment is approved.

The risk tier assessment has seven indicators at two concern levels.

| Concern level | Indicators |
| --- | --- |
| High | Code execution, instruction manipulation, MCP server references, network access patterns, hardcoded credentials |
| Medium | Filesystem access scope, tool calls |

Several of these ratings turn on how far a Skill can reach. Code execution is High because scripts in the Skill directory (`*.py`, `*.sh`, `*.js`) run with full environment access. A reviewer therefore runs each script in a sandboxed environment and compares its output with what the Skill's description promises.

MCP server references are High for a related reason. When instructions name a tool from an MCP server, in the form `ServerName:tool_name`, access extends beyond the Skill itself.

Filesystem access scope sits one level lower, at Medium. The signs to look for are paths outside the Skill directory, broad glob patterns, and path traversal with `../`. Any of the three might lead to data that the Skill was never intended to touch.